Your own key policy is what governs access to a customer-managed encryption key (CMEK) on Claude Platform on AWS. In the AWS KMS wizard's Edit key policy step, you click **Edit** and replace the whole policy with yours. That policy already hands the AWS account full admin control and grants the access the key needs. For this reason, select no key administrators, select no key users, and add nothing under **Other AWS accounts**.